A game studio uses self-hosted Claude Managed Agents to triage crash reports. Its Google Kubernetes Engine (GKE) cluster has already been upgraded automatically to 1.36.3-gke.1767000, the sandbox chart still uses Agent Sandbox `v1alpha1`, and a newer Managed Agents release is waiting. The build engineer is about to upgrade both Helm charts in the usual way.

On GKE 1.36.3-gke.1767000 or later, only the server chart gets that treatment. He upgrades `cma-server` and skips the upgrade guide's `helm upgrade` for the sandbox chart, `cma-sandboxes`. In its place he follows the migration path for his GKE version:

- **From 1.36.3-gke.1767000 up to, but not including, 1.37.2-gke.1325000:** GKE serves both `v1alpha1` and `v1beta1`. Hold automatic upgrades and move to `v1beta1` immediately. The move includes its own sandbox chart upgrade.
- **1.37.2-gke.1325000 or later:** GKE removes `v1alpha1`. Recover the cluster, and don't start with the move.

The studio's cluster falls in the first case.